Six optional parameters can follow `type` and `name` in a Messages API `web_fetch_20250910` definition. `max_uses` limits fetches, `allowed_domains` and `blocked_domains` filter domains (pick one, as they cannot be combined), `url_sources` can exclude URLs seen only in client-side tool results, `citations` enables citations, and `max_content_tokens` sets the maximum content length in tokens.

```json
{
  "type": "web_fetch_20250910",
  "name": "web_fetch",
  "max_uses": 10,
  "allowed_domains": ["example.com", "docs.example.com"],
  "url_sources": {
    "client_tool_results": { "type": "none" }
  },
  "citations": {
    "enabled": true
  },
  "max_content_tokens": 100000
}
```